**Auto mode in Claude Desktop's Code tab: who can use it**

Auto is a permission mode in the Code tab of Claude Desktop, the tab that runs Claude Code. In this mode Claude works without routine permission prompts, and a background classifier checks actions such as most shell commands and network requests before they run. On the Anthropic API, every user can select it, provided the session uses Claude Opus 4.6 or later, Sonnet 4.6 or later, Haiku 5.5, or a Fable model. An organization's administrators can switch auto mode off through the `disableAutoMode` key in managed settings.